The `k12-check-for-understanding` skill (anthropics/k12-teacher-skills) holds every string a student reads to the grade's reading level: stems, choices, directions and a figure's `<title>` and `<desc>` text. Terms that the grade's instruction teaches stay, so *numerator*, *denominator* and *equal parts* belong in a grade 3 item. Every other word is one the grade already has: "split into 4 equal parts" in place of "partitioned into fourths", and "find" in place of "determine". The standard's own wording is written for adults, so the meta block quotes it verbatim for the teacher while the item uses the students' words.